**From a budget number to a partner conversation with Claude Cowork**

A matter that is over budget is a number, while the reason it went over is what gets discussed with the law firm's partner. To have Claude Cowork name the responsible activity in every row of an outside counsel review, the prompt requests the driver alongside the variance. The analysis also has to become preparation for the call, which is why the prompt ends on the deliverable with the words "draft the talking points".